The tres-export-3rd-party-contacts skill in the TRES Finance plugin for Claude Code handles mixed-case addresses with a two-part rule. EVM addresses can appear in different checksummed forms, so the skill always compares them in lowercase when deduplicating. The exported workbook still preserves the original case. Deduplication uses a dictionary keyed on the lowercased identifier:

```python
accountIdentifier.lower()
```